Before signing off on an AI-assisted draft, a supervising partner makes his associates recheck every citation, because nobody can tell which ones came from a research database and which the model supplied from memory. The recheck takes up most of the time the draft saved.

The Litigation Legal plugin for Claude Cowork addresses this. Its drafting skills, such as /brief-section-drafter, tag every citation with the research source it came from. Anything drawn from model knowledge alone is flagged as [verify]. The partner can have associates run /brief-section-drafter and then look for the [verify] markers, which show what to confirm before anyone relies on the memo. The flag only marks an item as unconfirmed, so a person still has to check it. If an admin manages plugins, Litigation Legal may not be available yet.